**Questions and answers on the BlackRock Advisor Center plugin**

*Where is the plugin found, and what does it provide?*
BlackRock Advisor Center appears among the plugins in the Claude marketplace. It provides BlackRock Advisor Center 360° skills.

*What tools do the skills use?*
According to the listing, they use Advisor Center MCP tools.

*What kinds of work are covered?*
The plugin addresses portfolio review, capital gains and tax analysis, wealth projections, portfolio observations and opportunities, guided portfolio building, guided benchmark selection and AC360 capability routing.

*How many skills are included, and what are they called?*
There are seven. Two have names that begin with "guided": `guided-benchmark-selection` and `guided-portfolio-builder`. Two begin with "portfolio": `portfolio-observations-and-opportunities` and `portfolio-review`. The remaining three are `ac360-capability-router`, `tax-and-capital-gains-analysis` and `wealth-projections`.

*Which skill creates or changes portfolios?*
That is `guided-portfolio-builder`, whose four actions are building, importing, modifying and cloning portfolios.

*Does the builder make changes as soon as it is asked?*
It does not. The builder's description attaches a condition to all four actions: the advisor first confirms the holdings and the write action, and the skill proceeds after that.

*What can a new portfolio be built from?*
An advisor can ask the builder to work from tickers or weights, or to create a portfolio from a statement. The confirmation requirement applies in each case.